One instruction from a user, such as asking claude-sonnet-5-6 to review a codebase, can set off several rounds of tool calls, each resolved in its own API request. Counting tokens request by request would split that job into pieces. The Claude API's beta task budgets feature counts the job as a whole instead: all the work done in response to a single user message containing no tool results. The name for this unit is the agentic turn, also known as the agentic loop.